**Does ip-clause-review just list problems clause by clause?**

No. Two items on the pre-delivery checklist of the ip-clause-review skill, in Anthropic's claude-for-legal ip-legal plugin, require more. Every 🔴 and 🟠 issue in the memo must come with specific replacement language, so those findings include wording to propose and not only a description of the defect. The checklist also requires that cross-clause consistency was checked, not just each clause in isolation. That check asks, for example, whether the warranties cover everything the license grant covers, whether the indemnity covers what the warranty promises, and whether termination pulls the license back.